**How releases reach `main` in the public Anthropic Python SDK repository**

At a release of the Anthropic Python SDK, the public repository's `main` branch receives a merge from a dedicated release branch, and release-please performs that merge. Because the branch is reserved for automation, people are asked to stay off it: no pull requests aimed at it, no manual merges into it and no manual pushes. The CLAUDE.md of anthropic-sdk-python sets these limits for the branch where release-please runs, which is called `next`.